Real-time, recipe-specific guidance was the quality users most consistently named as distinctive after six months of testing that covered multiple prototypes. Cooks who went faster, slower or out of order were met by a system that adapted to them. The product under test was the AI kitchen device built on Claude by Gambit Robotics, and the feedback is reported in Anthropic's customer case study.